Basic facts about a household appear in one table near the start of a client review prep document: who is in it and their ages, the year they became clients, when they were last reviewed, and total assets under management (AUM) across their accounts. Accounts are listed by masked number, each with registration type, title and opening date, and a final row holds the risk profile or investment policy statement (IPS) target. This table is the Client Snapshot in the template for the `/pre-meeting` skill of Anthropic's Claude for Financial Advisors plugin.